On bare-metal hosts at a brewery, a Python batch-notes assistant shells out for a SPIRE token and saves it to a temporary file before calling the Claude API. The developer wants it all in process.

The Anthropic Python SDK accepts a token provider for Workload Identity Federation. With py-spiffe, `JwtSource()` connects to the SPIRE Agent socket at `SPIFFE_ENDPOINT_SOCKET` and fetches a JWT-SVID, the signed identity token. Note that `audience` is a set of strings.

```python
import os
import anthropic
from anthropic import WorkloadIdentityCredentials
from spiffe import JwtSource

jwt_source = JwtSource()


def fetch_jwt_svid() -> str:
    return jwt_source.fetch_svid(audience={"https://api.anthropic.com"}).token


client = anthropic.Anthropic(
    credentials=WorkloadIdentityCredentials(
        identity_token_provider=fetch_jwt_svid,
        federation_rule_id=os.environ["ANTHROPIC_FEDERATION_RULE_ID"],
        organization_id=os.environ["ANTHROPIC_ORGANIZATION_ID"],
        service_account_id=os.environ["ANTHROPIC_SERVICE_ACCOUNT_ID"],
        workspace_id=os.environ.get("ANTHROPIC_WORKSPACE_ID"),
    ),
)
```

The function itself is passed as `identity_token_provider`, not its result. The SDK calls it before each token exchange, which removes the need for spiffe-helper or a token file.